**Flashcards: Claude Tag API Bundle errors**

All cards concern the Claude Tag API, a beta that only Claude Enterprise organizations can use. A Bundle holds items such as credentials and domain entries, which allow or block hosts.

**Card 1.** *An error message mentions a "Bundle Domain". What is it, and what kind of request failed?*
It's a domain entry. Domain errors come from requests that change a Bundle's domain entries.

**Card 2.** *Which domain error doesn't have status `400`?*
Only `domain_already_exists`, whose status is `409`.

**Card 3.** *A delete request returns "the Bundle Domain is read-only". Name the code and status.*
The code is `domain_read_only` and the status is `400`. An update to a read-only entry fails the same way.

**Card 4.** *Which code goes with "match.hosts: a network rule of the organization that this API cannot change blocks requests to a host"?*
`credential_host_restricted`, status `400`, returned for a domain entry request that tried to allow a host.

**Card 5.** *Give two examples of the block entry behind card 4.*
One is a read-only entry. Another is an entry inside a Bundle that the API can't change.

**Card 6.** *Adding a credential returns `503` with `create_outcome_unknown`. Is it safe to send the request again?*
Yes, and that's the fix. The API couldn't confirm whether the credential was stored, and a resend doesn't add a duplicate.

**Card 7.** *You've decided to contact support about a failed call. What do you include, and where do you find it?*
Include the `request_id`, taken from the response body.